Airtable for Claude, the Airtable connector in the Claude marketplace on claude.com, comes with a statement of when it fits best. Its listing says it "is ideal anytime you need quick access to structured internal data to inform your conversation." That assessment is the listing's own, and it names a specific situation: a Claude conversation that depends on internal data kept in structured form in Airtable.